# Review comments: a proposal to allow "only Claude Code" through Claude apps gateway

**The proposal.** A platform engineer runs Claude apps gateway, the self-hosted service between developers' Claude Code clients and the model provider. The engineer suggests a rule in front of it that inspects the `User-Agent` header and treats a matching value as proof that the request came from Claude Code.

**Comment 1: the header proves nothing.** Any client can set `User-Agent`, and the same holds for other request fields. They are suitable for routing or for metrics. They should not be treated as evidence of which program sent a request.

**Comment 2: the token does not settle it either.** A gateway sign-in token identifies the developer who approved the sign-in. It does not identify the program that uses it. Claude Code signs in with no client ID or secret of its own, which leaves a gateway no way to verify which program is signing in.

**Comment 3: base access on the person.** The gateway maps identity provider (IdP) groups to model allowlists, managed settings policies, and upstreams (model providers). Model access is enforced server-side, on the gateway. Managed settings work differently: the gateway selects the policy for the group, and the Claude Code CLI applies it at the managed settings tier.

**Comment 4: use telemetry to see who used what.** Every telemetry destination configured on the gateway gets OpenTelemetry Protocol (OTLP) metrics by default, carrying token counts, model, and user identity. Logs and traces are not sent by default and must be opted into for each destination.

**Outcome.** Drop the rule as a proof of origin, and keep `User-Agent` only for routing or metrics.